Whether a Claude Enterprise MCP tunnel (release 3.0.0 or later) runs on Helm, runs on Docker Compose, or uses your own server certificate, its printed certificate authority (CA) fingerprint has one format: 64 hexadecimal characters in lowercase, stripped of label and colons. The format is identical because the three commands differ only in how they read the CA certificate. All of them run `openssl x509` with `-noout -fingerprint -sha256` and finish with the same `cut` and `tr` pipeline, as in the version for your own server certificate:

```bash
openssl x509 -in ca.crt -noout -fingerprint -sha256 | cut -d= -f2 | tr -d : | tr A-F a-f
```